**Version history of the "path escapes plugin directory" check**

The Claude Code check behind "path escapes plugin directory", which rejects plugin component paths leading outside the plugin, was narrower in older versions. Before v2.1.251, a `commands` path declared in a marketplace entry was loaded even when it pointed outside the plugin directory. Before v2.1.257, the check on paths that a plugin declares considered only how the path was spelled and ignored where a symlink led.